**Q: Which legal plugins are there for Claude? Names are enough.**

Anthropic's Claude for the legal industry guide lists twelve plugins designed for legal professionals:

1. Commercial Legal
2. Corporate Legal
3. Employment Legal
4. Privacy Legal
5. Product Legal
6. Regulatory Legal
7. AI Governance Legal
8. IP Legal
9. Litigation Legal
10. Law Student
11. Legal Clinic
12. Legal Builder Hub

A plugin is a single installable package that bundles skills, subagents, and connectors for a practice area. Anthropic says that these twelve expand beyond its initial legal plugin, launched in early 2026, and align to more specific practice areas.